After months of use, a recruiter's background assistant has memory full of stale entries: a hiring manager who changed roles, a preference that was later reversed. The team maintaining it also suspects it misses trends that no single wake-up could notice.

Anthropic's guide "Building always-on agents" describes an optional addition called dreaming. The usual memory of an always-on agent (user instructions, user notes, past messages, and task progress) is saved during a run, one brief period of work. Dreaming instead reviews past sessions, the transcripts of messages and tool calls, in order to curate memories.

It can replace outdated entries, which addresses the recruiter's stale notes, and it can find patterns that only show up across many runs. The guide points readers who want more detail to Anthropic's post on agent memory.